**Our support inbox is noisy and the big fires get buried. Does Anthropic's email-agent demo have an example for flagging the important ones?**

It does. The email-agent demo in anthropics/claude-agent-sdk-demos includes an example action template named "Label Urgent Customer Support Emails". Actions are one-click operations in the chat, each defined by a TypeScript template. This one has the id `label_urgent_customer_support` and lives in `agent/custom_scripts/actions/label-urgent-customer-support.ts`.

The action identifies support emails that either contain urgent keywords or come from VIP customers, and it labels them. Its only parameter is `hoursBack`, an optional number that says how far back to check and defaults to 24:

```typescript
properties: {
  hoursBack: {
    type: "number",
    description: "How many hours back to check (default: 24)",
    default: 24
  }
},
required: []
```